Consider a service that runs Claude Haiku 4.5 through a regional endpoint on Claude Models on Google Cloud (Google managed) and is being upgraded to Claude Sonnet 5.6. Its current endpoint can't stay, because no regional endpoint there serves Claude Sonnet 5.6. The same is true for services upgrading from Claude Sonnet 4, Claude Sonnet 4.5 or Claude Sonnet 4.6. Point the requests at a global endpoint or a multi-region endpoint instead.